**Keeping checkpointing off for non-interactive Claude Code runs across an organization**

An organization can make sure that Claude Code takes no file snapshots in `-p` runs and Agent SDK sessions, provided it uses Claude Code v2.1.331 or later. The way to do it is a `false` value in managed settings, the settings the organization deploys. Any other value, or the same value in a user, project, or local file, has no effect in those two modes. The key in question is `fileCheckpointingEnabled`.